Retention and conflicts purposes are why finished matters stay readable in Anthropic's corporate-legal plugin from the claude-for-legal repository. Archiving there is not deletion. A closed matter stops being active, its close date is written to `history.md`, and its folder is relocated to `matters/_archived/<slug>/`. The command in the `matter-workspace` skill that does this takes the matter's slug, its short name:

```
/corporate-legal:matter-workspace close <slug>
```